For looking up Indian Railways trains and stations in Claude, the listed tools include `find_train`, `find_station`, `find_trains_between` and `stations_near`. Live running and schedules are covered by `get_live_train_status`, `get_station_board` and `get_train_schedule`. Four more tools in the same area are `get_coach_position`, `food_at_halts`, `accessibility_help` and `rush_signal`. All eleven belong to RailCore, a connector in the Claude marketplace.